To read chats, files, projects, sessions, users, organization metadata, and organization settings through the Compliance API, along with the Activity Feed of organization events, an integration needs full Compliance API access. That access comes from a key made in claude.ai, and the people who create it are the primary owner or an organization owner. The key is called a Compliance Access Key, and its prefix is `sk-ant-api01-...`.